**Q: `inference_hooks_not_checked_reason` on project file uploads: boolean or enum?**

An enum, and a nullable one. On the `claude_project_file_uploaded` activity, which the Claude Compliance API returns from `GET /v1/compliance/activities` when a file is uploaded to a Claude project, the field accepts three strings: `"circuit_breaker_tripped"`, `"failed_open"` and `"unspecified"`. It can also be null, and since it is optional, it can be missing from the record altogether. A parser therefore has five cases to cover: the three string values, an explicit null, and no key at all. If you model the activity with a typed schema, declare the field as both optional and nullable so that neither of the last two cases breaks deserialization.